If a sandboxed process on Windows manages to spawn something out-of-band, the new process has no rights on the calling user's files, and connections it makes itself remain subject to the WFP (Windows Filtering Platform) egress fence, because it still bears the security identifier of `srt-sandbox`. One caveat is documented as a known limitation: traffic carried by a system service for that process. On this basis, Anthropic's Sandbox Runtime (srt) README claims that a distinct user SID structurally closes escapes through BITS, Task Scheduler, out-of-process COM with `RunAs="Interactive User"` and `PROC_THREAD_ATTRIBUTE_PARENT_PROCESS` onto a broker-owned process, which it calls the surrogate-spawn class.